**Auto mode and flagged recursive deletes in Claude Code**

Auto mode in Claude Code changed its handling of recursive deletes in version 2.1.352 (December 17, 2026). When its safety check flagged a recursive delete, auto mode began blocking the command even if an ask rule covered it. This applied where you can allow a blocked command. The ask rule's prompt then opens once you allow a retry.